**Q: Did Quillit spend a year or more getting its first Claude-based version built? I'd expect a research product to take about that long.**

A: It took much less time than that. According to Anthropic's case study, Quillit implemented its MVP (minimum viable product) with Claude in 3 months. The case study also says new features were added every 1-2 months. Quillit is a product developed by Civicom that uses Claude to streamline qualitative research for market researchers, and the case study notes that Quillit's team quickly learned to work with Claude during implementation.